An IT administrator supports an analyst whose Windows laptop can't start any Claude Code background session. Every attempt ends with `background service exited before it became reachable`, exit code 1, and `nothing on stderr`. Retrying changes nothing.

That exact combination, on Windows and on every start, points to the lock file. `daemon.lock` names a process that Claude Code can neither signal nor prove has ended. Each new background service (the process hosting background sessions) therefore decides another service holds the lock and exits.

The fix is to delete this file:

```text
~/.claude/daemon.lock
```

The analyst then opens the session or dispatches it again. A lock whose writer Claude Code can prove is gone gets replaced automatically and doesn't cause this failure, so deleting is meant for the repeating case.